**Idempotency of Archive Service Account**

Archive Service Account, a beta organization endpoint in the Claude API, is idempotent, meaning that repeating the call leaves the outcome the same as making it once. If the service account named in `POST /v1/organizations/service_accounts/{service_account_id}/archive` is already archived, the endpoint returns that service account again. Its `archived_at` field still shows the timestamp from the original archival, not the time of the repeated request.